**Worked example: a quarterly review deck with Beautiful.ai MCP**

Suppose a team lead needs slides for a quarterly review and has added Beautiful.ai MCP, the connector for the Beautiful.ai plugin, to Claude.

She begins by writing out what the presentation should cover. Beautiful.ai's Claude marketplace listing says that describing the need is how a deck gets made, and that the designed result lands in the user's workspace on the user's Brand Kit.

After reading the draft, she asks for changes in the same conversation. One slide needs rewriting, a new slide is needed for next quarter's goals, a crowded slide should be redesigned, and the whole deck should be restructured so that results come first. All four requests fall within what the connector can do.

Next she wants pictures. The connector can add images from stock photos, from web search or from her Team Assets, so she asks for one from Team Assets for the opening slide.

She then remembers last quarter's presentation, which needs an update too. The connector is not limited to decks that it generated, and it can work on any deck she already has. Its tools include six for searching: `find_presentations`, `find_presentation_templates`, `find_shared_slides`, `find_team_slide_templates`, `find_image_asset` and `find_workspace_users`.

For the appearance of both decks, the listing states that the connector checks how each slide renders, that is, how it displays, and fixes what looks wrong.